**The `response_type` shorthand in fastmcp**

`response_type` is the shorthand argument of fastmcp's `ctx.elicit()` that sets what kind of answer an MCP server requests from the user. According to Anthropic's `build-mcp-server` skill, it accepts primitives such as `str` or `bool`, a `list[str]` that becomes an enum, a dataclass, a TypedDict or a Pydantic BaseModel. Every one of these must be flat.

```python
await ctx.elicit("Pick a color", response_type=["red", "green", "blue"])  # enum
await ctx.elicit("Enter email", response_type=str)                         # string
await ctx.elicit("Confirm?", response_type=bool)                           # boolean
```